A developer running a board-game forum pastes forty posts into one moderation prompt for the Claude API, separated only by blank lines. Many posts contain blank lines themselves, so nothing marks where one ends, and no post has a label that a reply could refer to.

The batch moderation pattern wraps each message in an XML-like tag with an ID taken from its index in the list. The tagged messages go inside `<messages>` tags. The unsafe categories, the kinds of content to flag, go one per line inside `<categories>` tags. In Python:

```python
unsafe_category_str = "\n".join(unsafe_categories)

messages_str = "\n".join(
    [f"<message id={idx}>{msg}</message>" for idx, msg in enumerate(messages)]
)

assessment_prompt = f"""Determine the messages to moderate, based on the unsafe categories outlined below.

Messages:
<messages>
{messages_str}
</messages>

Unsafe Categories:
<categories>
{unsafe_category_str}
</categories>"""
```

Response format instructions follow in the same prompt. Each forum post now has boundaries and an ID that Claude's reply can cite.